**Making a work poll wait instead of returning at once**

By default, a request to the Claude API's beta Poll for Work endpoint comes back immediately if the self-hosted environment's queue has no work available. Holding the request open while work arrives takes a wait time of 1 to 999 milliseconds, passed in the query parameter `block_ms`. This request waits up to half a second:

```
GET /v1/environments/{environment_id}/work/poll?block_ms=500
```

A full second (1000) is outside the allowed range, and so is 0. Developers need not send this request by hand, since the pre-built environment worker from the SDKs and CLI does the polling.